A team preparing to have humans and AI agents work together can test its groundwork on five points. The first is whether needed information and access are public and widely searchable, and the second is whether the team can list its members, human and agent, and say what each one owns. The remaining three ask about access to the right tools for every member, rubrics or tests for verifying key work products, and a clear north star (an ambitious, wide-reaching goal) that all can refer to. Anthropic poses these questions in its June 24, 2026 article "Building effective human-agent teams."